**Q: I've used plenty of integrations that only pull data. Is the Hevy plugin for Claude another one like that, with no way to add or change anything?**

It isn't limited to pulling data. The Claude plugin for Hevy, a mobile app for tracking gym workouts, provides four create tools and one update tool:

- `create_hevy_plan`
- `create_hevy_routine`
- `create_hevy_routine_folder`
- `create_custom_exercise`
- `update_hevy_routine`

The create tools are named for plans, routines, routine folders and custom exercises, while the single update tool is named for routines. Hevy's marketplace listing also says that you can ask Claude to build routines and training programs and save them directly to your Hevy account.